Capturing a single Zoom authorization redirect without running any local server can be done with a capture URL, where the `code` arrives in the query string of a recorded request. You then exchange that code for tokens yourself, since no OAuth backend is involved. The code is sensitive: it should be exchanged right away, the approach should be limited to short-lived development testing, and shared or long-lived capture URLs should be avoided. The Zoom plugin's OAuth guide names `webhook.site` for this purpose, with URLs like `https://webhook.site/your-token`, and calls it the fastest path for a one-time capture.